If a Claude Enterprise MCP tunnel gets no requests from Claude, open the tunnel's page in claude.ai and read its status. Claude sends nothing to a tunnel while the status is **Needs certificate**. A second case can mislead: the page looks healthy, yet the connector still fails or lists no tools. Check the tunnel client's connection separately then, because connection state is something the **Ready** label doesn't report.